**What does ASAPP do, and how is Claude involved?**

ASAPP builds AI for customer service. According to Anthropic's Claude Platform case study on the company, ASAPP has worked for over a decade to transform contact centers, the teams and systems that handle customer inquiries, using AI. It uses Claude to power its AI-driven customer service solutions, which let businesses give customers efficient, personalized help. The product at the center of the case study is GenerativeAgent, ASAPP's Claude-powered solution for automated customer conversations. Companies that use ASAPP's platform can instruct GenerativeAgent on how to help solve their customers' problems, and ASAPP accesses Claude through Amazon Bedrock.